"Why is it sometimes slow?" a ferry company's operations lead asks about the timetable assistant on its website. The developer has been blaming long passenger questions alone and has no fuller answer to give.

What the lead is describing is latency, the time a Claude model takes to process a prompt and generate an output. Various factors can influence it. The size of the model is one. The complexity of the prompt is another. A third is the underlying infrastructure, which supports both the model and the point of interaction. These are examples, and other factors can play a part too.

The developer's explanation therefore covered only part of the picture. Once the prompt performs well, the Claude API offers practical steps: choose a model that fits the speed and quality needs, such as Claude Haiku 5.5 for speed-critical use, reduce prompt and output tokens while maintaining high performance, and stream responses.